**Q: My understanding is that Dynamic Client Registration is the standard way for MCP clients to get a client ID. Should I build our authorization server around it?**

That understanding is out of date for version 2026-07-28 of the Model Context Protocol (MCP) authorization specification. OAuth 2.0 Dynamic Client Registration (RFC 7591) is deprecated there. Authorization servers and MCP clients MAY still support it, but it is kept for backwards compatibility with authorization servers that don't support OAuth Client ID Metadata Documents. For your authorization server, support Client ID Metadata Documents (draft-ietf-oauth-client-id-metadata-document-00), which authorization servers and MCP clients SHOULD support, and treat Dynamic Client Registration as optional.